**`isolatePeerMachines` precedence in Claude Code**

`isolatePeerMachines`, which makes Claude Code ask before Claude's `SendMessage` reaches a session on another machine, can go in any settings file. A `true` in managed settings, `--settings`, `.claude/settings.local.json`, or user settings applies over any `false`. A `true` in `.claude/settings.json` is weaker from v2.1.361 on: it applies unless `false` is set by the `--settings` flag, by a `.claude/settings.local.json` that git doesn't track, or by managed settings other than the user-writable Windows HKCU registry.